If a permission is granted on turn five, a provider drops out, or a plugin or MCP server connects after the first request, the `tools` list sent to the Claude API may no longer match the earlier one. Replayed `thinking` blocks then fail the preserved-thinking prefix check, and the diagnosis reads `tool_set_changed`. The cleanest prevention is to declare every tool at the start. For a true latecomer, never append an ordinary definition: give it `defer_loading: true`, which is harmless until the tool is referenced, and introduce it with a `tool_addition` inside an appended system message, on a model that accepts such messages.